Sometimes Claude Code has to assume how large a model's context window is, and by default it then compacts the conversation when it reaches that assumed size. This happens when no auto-compact window is set and the session runs on a model ID that Claude Code doesn't recognize. An LLM gateway alias such as `my-gateway-opus` is a typical example of that kind of ID.